**One rambling thinking block sits halfway through my transcript. Is cutting it any worse than trimming the oldest ones?**

*I assumed a removal is a removal.*

Position decides the outcome. Preserved thinking on the Claude API verifies the thinking blocks you replay, and each block's `signature` records the previous thinking block along with the conversation. Trimming from the start or the end of the history costs you the reasoning in the removed blocks, while the ones you keep remain valid. Cutting from the middle invalidates every thinking block after the gap. With blocks 1 to 6, deleting block 3 invalidates 4, 5 and 6. To get rid of block 3 safely, remove 1 to 3 or remove 3 to 6, so that what remains is an unbroken run.